**What a non-Anthropic base URL turns off**

Pointing `ANTHROPIC_BASE_URL` at a host that is not Anthropic's began to disable one Claude Code feature in version 2.1.196, released June 29, 2026. Setups using `CLAUDE_CODE_USE_BEDROCK`, `CLAUDE_CODE_USE_VERTEX` or `CLAUDE_CODE_USE_FOUNDRY` already behaved this way, and the release matched them. The feature switched off in all of these cases was Remote Control.